Equivalent evaluation performance is the test that a broad Skill must pass before it replaces several narrow ones. A Skill named `sales-operations` should take over from `updating-crm-records`, `querying-pipeline-data`, and `formatting-sales-reports` only after evaluations show that it matches them. Until then, the workflow-specific Skills stay in use with Claude. This approach to organizing Agent Skills at scale is known as starting specific and consolidating later.